**Q: Need to collect the same detail for several items, count unknown up front. How do I do that in an interactive Claude Code command?**

Use "Iterative Collection", Pattern 4 in the interactive-commands reference of the plugin-dev plugin's command-development skill (anthropics/claude-plugins-official). It has three steps built on AskUserQuestion, the tool a slash command uses to ask the user questions.

First, ask how many items to collect. The example asks "How many team members should we set up?" under the header "Team size", offering 2, 3, 4 or 6 people. Next, call AskUserQuestion once for each item from 1 to N and store each answer. In the example that question is "What role for team member [number]?" with the header "Role". Finally, after all N are collected, generate one configuration file, which in the example holds all team members and their roles.